A file called `Tesla_Financial_Model_2024-10-27.xlsx` illustrates how a completed financial model should be named: the company comes first, then `Financial_Model`, then the date, joined by underscores and ending in the .xlsx extension. The general pattern is `[Company]_Financial_Model_[Date].xlsx`. Claude is instructed to use it when saving the output of Task 2 of the initiating-coverage skill, an equity-research skill in Anthropic's GitHub repository anthropics/financial-services.